**Skill upload errors in Claude**

Upload errors occur when Claude rejects the ZIP file holding a custom skill's folder. A custom skill teaches Claude your specific workflows and is uploaded from Customize > Skills. Common reasons for a failure are:

- The ZIP file exceeds size limits.
- The skill folder name doesn't match the skill name.
- The required `skill.md` file is missing.
- The skill name or description contains invalid characters.